Pausing during an async tool call takes one of two forms on the Claude Messages API, for select models such as Claude Mythos 5.2. The first is the wait tool, which your application declares in `tools` and answers; Claude calls it when it has nothing else to do or say until a result arrives. The second is ending the turn, for example to answer the user. Neither form closes the slow call, which keeps running until its outcome comes in a later message.